# Incident review: the slow research agent that looked fast

**Background.** A TypeScript service on the Claude API starts Managed Agents sessions that compile research briefs. The service has OpenTelemetry tracing set up for the Anthropic SDK, which means the SDK emits spans inside the service. That configuration is supported: on the Claude API, SDK tracing has the status Available for Managed Agents as well as for the Messages API, with all models in both cases.

**What happened.** Users reported that briefs arrived late. The on-call engineer opened the traces and found short, healthy spans for each event the service had sent to a session. Nothing in them explained the delay, so the engineer first suspected a broken exporter.

**What the review found.** The exporter was working. The spans on screen were the ones SDK tracing is meant to produce, since an event sent to a session is a request from application code, and such requests are what the SDK traces. The time that users noticed was spent inside the session, where the agent made model requests and used tools that the API ran for it. Both kinds of work come under API tracing, which the team had never set up.

**The rule behind it.** Managed Agents tracing has two parts. SDK tracing reports what your code sends. API tracing reports the session and the agent's work within it.

**Follow-up actions.**

1. Set up API tracing, so that model requests and API-run tools become visible.
2. Keep SDK tracing, so that the events the service sends remain visible.
3. Tell on-call engineers that a request's SDK span and API span share a name, and that the span kind or `service.name` tells them apart.